**Whole-transcript and sub-transcript operations**

Compaction and tool-result clearing both shrink an agent's context on the Claude API, and the clearest way to tell them apart is by how much of the transcript each one touches.

Compaction operates on the whole transcript. It takes a conversation approaching the context window limit, writes a summary of it, and reinitiates the conversation with that summary. Nothing is exempt: user messages, assistant messages, tool calls, tool results and even earlier compaction blocks are flattened together. Because of this reach, compaction deals with every kind of context growth, not only tool output. The summary aims for high fidelity, holding on to key facts, open questions and architectural decisions while shedding redundancy, so that performance degrades as little as possible. It remains lossy by design. Compaction that is too aggressive can discard a subtle detail whose importance shows up only later.

Tool-result clearing operates on part of the transcript. It goes through the message list and swaps old `tool_result` content blocks for a short placeholder. User messages and assistant reasoning stay as they were, and so does the `tool_use` block that records the call. The model therefore still knows that it made the call, even though the payload is gone.

That narrow scope matters because a tool result, once returned, counts against the context budget on every turn that follows. An agent rarely needs the raw output of a call made deep in the history. For re-fetchable content such as a file it can re-read or an API response it can re-request, clearing is one of the safest, lightest-touch ways to reclaim space, and the way to recover cleared data is to call the tool again.